The Update Plugin endpoint, `POST /v1/organizations/plugins/{plugin_id}`, belongs to the Plugins API for Claude Enterprise organizations. It changes which stored version of an organization-owned Plugin is served to members, and a typical use is rolling back to an earlier version. The call only selects among versions that are already stored, so no new version is created. It also pins the served version, and that pin cannot currently be undone, neither through the API nor in claude.ai. Claude Platform (Claude Console) organizations and organizations with HIPAA readiness enabled cannot use it.